The example kitchen renovation prompt in the Claude Academy use case "Turn inspiration into design plans" asks Claude to research five categories: countertops, cabinets, flooring, backsplash and hardware. For each category it wants 3-5 options at budget, mid-range and premium levels, with brands, pricing, quality ratings and investment priorities. It also requests a workbook containing a style guide with hex codes, a material database, three packages with auto-calculating formulas, and an ROI (return on investment) sheet.